**The first object just landed in our bucket, six minutes after I switched the workspace over. Are we good to go?**

Give it 10 more minutes. With Enterprise Frontier Safeguards (EFS, in beta), customer-owned storage means that your Sealed Safety Data (encrypted prompts, responses, and model reasoning) is stored in a bucket in your own cloud account. The first new object starts a second wait, so count 10 minutes from its arrival before you continue with your checks or your move to production.

Six minutes is normal for the first stage. A new workspace, or one that had no bucket before, usually starts using customer-owned storage within 10 minutes, although it can take longer. Watch for the first new object instead of relying on the clock alone.